Any prior authorization letter template, whatever the decision, can include the date, the provider, the member, the requested service, the codes and the coverage policy. The date uses `[DATE]`. The provider is covered by `[PROVIDER_NAME]` and `[PROVIDER_NPI]`, and the member by `[MEMBER_NAME]`, `[MEMBER_ID]` and `[DOB]`. The request is described with `[SERVICE_DESCRIPTION]`, `[CPT_CODES]` and `[ICD10_CODES]`, and the policy with `[POLICY_ID]` and `[POLICY_TITLE]`. Together these are the placeholders common to all letters in the Prior Authorization Review skill from anthropics/healthcare.